An engineering manager has three requests for the team's Claude Code plugin. One person wants inputs checked before a record is created, another wants a report produced without being asked questions, and a third works across GitHub and Jira.

The `mcp-integration` skill in the plugin-dev plugin (anthropics/claude-plugins-official) describes three patterns for using MCP (Model Context Protocol) servers, and each fits one request.

- **Simple Tool Wrapper:** a command uses MCP tools with user interaction, to add validation or preprocessing before MCP calls.
- **Autonomous Agent:** an agent uses MCP tools for multi-step workflows without user interaction.
- **Multi-Server Plugin:** several servers share one configuration, for workflows spanning multiple services.

The third pattern looks like this:

```json
{
  "github": {
    "type": "sse",
    "url": "https://mcp.github.com/sse"
  },
  "jira": {
    "type": "sse",
    "url": "https://mcp.jira.com/sse"
  }
}
```